An integration that waits for a webhook announcing the end of a scan won't receive one anymore, because that event type was dropped. An integration that parses the ID of a finding, meaning a reported vulnerability, must now handle it as a string. Both changes, the end of scan completed events and string finding IDs, belong to webhooks in the new experience of Claude Security, the Enterprise-plan beta.